A streaming client of the Claude Messages API never sees a conversation summary arrive piece by piece. The entire summary comes in a single `content_block_delta`, preceded by `content_block_start` and followed by `content_block_stop`, which differs from how text blocks stream. This is the event sequence for the `compaction` block produced by threshold compaction, the beta feature turned on with a `compact_20260112` edit and the `compact-2026-01-12` header.